Turn-scoped reminders (`role: "system"` messages with `clear_at: "next_user_message"`) work with prompt caching in a Messages API tool loop. Earlier copies stay in `messages` unchanged, so the prompt cache keeps matching. On models with preserved thinking there is a second benefit: thinking blocks that come later in the conversation also stay valid. The feature is in beta and requires the header `mid-conversation-system-clear-at-2026-08-21`.